**Tagged ID prefixes: `fdis_`, `fdrl_`, `svac_`, `wrkspc_`**

Tagged IDs in the Claude API's Create Federation Rule example begin with a prefix that shows the kind of object they refer to:

- `fdis_` marks a federation issuer, as in `fdis_01SDCCSbTxrXDpWc1phhtcfK`.
- `fdrl_` marks a federation rule, as in `fdrl_01SDCCSbTxrXDpWc1phhtcfK`.
- `svac_` marks a service account, as in `svac_01SDCCSbTxrXDpWc1phhtcfK`.
- `wrkspc_` marks a workspace, as in `wrkspc_01AbCdEfGhJkLmNpQrStUvWx`.

Three of them appear in the request to `POST /v1/organizations/federation_rules`, and the `fdrl_` ID arrives in the response.